**Q: I've run agents on long jobs myself and had mixed luck. What did Rakuten find went wrong on unattended runs before Claude Fable 5?**

Yusuke Kaji, General Manager of AI for Business at Rakuten, found that leaving an agent alone on a multi-hour task was a gamble before Claude Fable 5. On a job meant to run five hours or a full day, one early wrong assumption could burn the entire run, and the only way to catch it was a person checking in. Anthropic's July 2026 article identified the failure mode as a lack of self-verification. Any model can take a wrong first step, but the models before Fable 5 did not check their own work as they went, so an early wrong turn went unnoticed and compounded into a suboptimal result hours later.